**Skipped feature flags in Claude Code behind a gateway**

Some Claude Code features only work after the CLI fetches feature flags. That fetch doesn't happen in a session signed in through the self-hosted Claude apps gateway, which leaves the flag-dependent features unavailable to developers there. Someone on such a session who finds importing missing has hit this limit: among the affected features are the slash command `/import` and the shell command `claude import`.